The web fetch tool in the Claude API retrieves specific webpages and PDFs, and Claude does not call it for every prompt. General-knowledge questions and open-ended questions that reference no particular page get a direct answer with no fetch. "What are best practices for REST API design?" is an example: even with `web_fetch` in the request's `tools`, Claude answers it directly.